Databases on AWS is a plugin listed in the Claude plugin marketplace on claude.com. Its listing describes it as "Expert database guidance for the AWS database portfolio." The listing names four kinds of work for the plugin: designing schemas, executing queries, handling migrations, and choosing the right database for a workload. The page for the plugin is at claude.com/marketplace/plugins/databases-on-aws and carries an "Add to Claude" button.